Fast mode on the Claude API fits when two conditions hold: the seconds saved are worth twice the standard price, and the task needs Opus-5.5-level intelligence. It runs Opus 5.5 with faster inference, and its gain is mostly in output tokens per second (OTPS), the rate of generation, rather than in time to first token (TTFT), the wait before any response appears. Tasks made of many short calls therefore may not benefit enough to justify the higher price.